**Q: Once a turn is finished, its thinking no longer counts toward my input tokens. Is that true on Claude Sonnet 5.6?**

No. On Claude Sonnet 5.6, thinking from earlier turns stays in context and is billed as input. This is a change if you're migrating from Claude Sonnet 4.5, Claude Sonnet 4 or Claude Haiku 4.5, and it means that long conversations can cost more than they did on those models.

Claude Sonnet 5.6 also has a larger context window and a larger output limit than those three models. The larger window holds a longer conversation, but the retained thinking is still billed. For something like a tutoring app with many turns per session, base your estimate on whole conversations instead of single turns.